**Team totals that add up to more than the whole**

Devon, an operations analyst, split a day's Claude artifact counts by team and summed the rows. The sum came out larger than the company-wide figure, and he suspected a bug in his script.

The script may be fine. On the Claude API's `GET /v1/organizations/analytics/artifacts` (Get Artifact Activity), the optional `group_by[]` parameter breaks results out by `product`, `user_id` and/or `rbac_group_id`, with at most 100 entries. Grouping by `rbac_group_id`, the role-based access control group, attributes a user to every group they held at any point during the requested UTC day. The grouped rows are not an exclusive partition, so someone in two groups is attributed to both. Devon should take the organization total from an ungrouped request and use this one to compare teams:

```bash
curl -G https://api.anthropic.com/v1/organizations/analytics/artifacts \
    -H 'anthropic-version: 2026-10-21' \
    -H "Authorization: Bearer $ANTHROPIC_API_KEY" \
    -d 'date=2026-09-01' \
    -d 'group_by[]=rbac_group_id'
```